Step 4 of binder-gauntlet, scoring, pose agreement and clustering, is a CPU step in Anthropic's `life-sciences` repository that reads `predictions/` and `backbones/`. It runs an ipSAE script, the interface score of Dunbrack, 2025, over each prediction's aligned-error output, and takes ipTM and interface pLDDT from the predictors' own confidence files. Pose agreement between the design model and each refold is measured with DockQ or an interface RMSD. Structural clusters of binders come from all-against-all TM-align or US-align.